**Hand-edited rules that do nothing**

After hand-editing her team's list of what Claude Code may and may not do, Beatriz, a release manager, notices that two new entries change nothing. She nearly adds them a second time.

Claude Code's configuration warnings identify both problems with these permission rules. The first warning is `Invalid permission rule "..." was skipped: Malformed Tool(content) rule`. It quotes the entry and says that Claude Code skipped it because it isn't a well-formed `Tool(content)` rule, which is a tool name followed by content in parentheses. The second warning is `matches no tool · check for typos`, also worded `matches no known tool — check for typos`, and it appears when a name matches no known tool.

Beatriz corrects the form of the quoted rule and fixes the spelling of the tool name in the other.